A warehouse operations assistant needs four things: to read files, to call the company's own stock lookup, to reach a third-party service, and to know the house rules for packing pallets. The developer has been pasting descriptions of all four into one prompt.

An agent in Claude Managed Agents (beta) is a reusable configuration with separate fields for these needs. The `tools` field lists what the agent can use and combines three kinds: pre-built agent tools, MCP tools and custom tools. File reading comes from the pre-built set, and the stock lookup fits as a custom tool. The `mcp_servers` field lists MCP servers, which provide standardized third-party capabilities, so an outside service offered that way goes there. The `skills` field supplies domain-specific context with progressive disclosure, which suits the packing rules.